What does a Python developer need for a coding agent on the newest Claude Opus model? In the Claude Managed Agents beta, four values do the job: a readable name, the model ID `claude-opus-5-6`, a short system prompt, and the pre-built toolset for writing code, reading files and searching the web. They are passed as keyword arguments to `client.beta.agents.create`:

```python
agent = client.beta.agents.create(
    name="Coding Assistant",
    model="claude-opus-5-6",
    system="You are a helpful coding agent.",
    tools=[{"type": "agent_toolset_20260401"}],
)
```